An administrator at a design agency runs a Model Context Protocol (MCP) authorization server. Some clients were entered by hand, and others signed themselves up automatically. He wants to accept clients that identify themselves by web address but fears locking out the existing ones.

Nothing has to be migrated. SEP-991, the MCP proposal created 2025-07-07 that adds OAuth Client ID Metadata Documents (an HTTPS URL as the `client_id`, serving JSON metadata), is fully backward compatible. Pre-registered clients continue working unchanged, and so do existing Dynamic Client Registration implementations. Servers can adopt the new method incrementally.

When he is ready, his server advertises support in its OAuth metadata:

```
client_id_metadata_document_supported: true
```

Clients can detect that support, and where it is unavailable they can fall back to Dynamic Client Registration or pre-registration. His server may support any combination of the three approaches.